**Briefing: the Sitelas plugin in the Claude marketplace**

*What it is.* Sitelas is a plugin listed in the Claude marketplace, at claude.com/marketplace/plugins/sitelas. Its listing summarizes its purpose in one sentence: "Build, edit and publish real websites from the conversation."

*What the user provides.* By the listing's account, the work begins with a description. The user says what site they want, and Sitelas works from that description.

*What Sitelas takes on.* The listing names four jobs that the plugin performs for a new site. Sitelas designs it, writes it, hosts it and publishes it.

*The condition on publishing.* Publication depends on the user. The listing says that Sitelas publishes the site "on your approval", so the decision to make a site public belongs to the person who described it.

*What follows publication.* The listing describes three kinds of help once the site is out. Sitelas helps the user edit the site. It helps the user answer the messages that arrive through the site's contact form. It also helps the user connect their own domain, meaning a web address that the user holds.

These capabilities are the claims that the Sitelas listing makes for the plugin.